Prices of about $0.17, about $0.24, and $0.31 USD bought similar solve rates in Anthropic's Claude Opus 5.5 figures on its SWE-bench Pro subset: 96.4% to 97.5%, 96.0% to 97.1%, and 96.9%, in that order. All three approaches retried failed tasks at `high` effort. They differed in the effort level of the first pass, which was `low`, `medium`, and `high` respectively, so the `low` start was the least expensive of these escalation policies.